**Can I clean up old secrets once the restored server is running?**

*My plan for self-hosted Claude Managed Agents: restore, start the server, then delete the vault credentials we've since retired through the API.*

That order leaves a gap. The restored database holds the secrets that existed when you took the backup, and the server can use them as soon as it starts. Handle them before startup, at the service that issued them. For every vault credential that you replaced or removed after the backup, revoke the earlier credential there. Suppose you swapped a service's token for a new one two days after the backup: the restored vault holds the earlier token, so revoke that earlier token with the service that created it. This step follows the database swap and comes before you start the old server.